A travel planning chatbot on the Claude API works for several turns, then fails on a follow-up question with a 400 `invalid_request_error` that complains about something in the saved history:

```text
messages.{i}.content.{j}: Input tag 'fallback' found using 'type' does not match any of the expected tags: {tags}
```

Two conditions together produce this error. The conversation history contains a `fallback` block, and the failing request has no `server-side-fallback` beta. The block comes from server-side fallback, the beta feature in which the API retries a refused request on another model. An earlier turn used it, and the chatbot sent the resulting block back as part of the history.

The developer should find the code path that sends the follow-up and add the beta header `server-side-fallback-2026-07-01` there. The beta belongs on every request of the conversation.